**Decision Guide: Does Claude's GitHub Integration Fit Your Task?**

The GitHub integration in the Claude apps lets Claude read a repository and answer development questions about it. It's available on every plan, including Free. Use these checks before relying on it.

**Does the answer live in the code?** The integration fits. It retrieves file names, file contents, and branch content, which supports questions about how a module is structured or where a behavior is implemented.

**Does the answer live in the activity around the code?** The integration won't supply it. Commit history, pull requests, issues, and repository metadata aren't retrieved. Adding the repository won't let Claude summarize open issues or tell you who changed a file last month.

**Do you want changes made?** Look at Claude Code, which is the product for editing code, running commands, and opening pull requests in a repository.

**Is this a question for a single conversation?** Add the repository from the chat's **+** menu with **Add from GitHub**. That option is hidden until your GitHub account is connected to Claude. If you don't see it, visit https://claude.ai/customize/connectors/integration-github, select **Connect** or **Add** (the page shows one of the two), and reopen the menu. On Team and Enterprise plans, GitHub has to be turned on for the organization first.

**Will the answer inform a team decision?** Pair it with human expertise. Claude's analysis of repository content in a project works best as a starting point for team discussion. Since Claude hasn't seen the pull requests or issues, colleagues who took part in them can add reasoning that the files alone don't show.